**Prefix layers that change on different schedules**

Take a Claude API prompt built in layers: tool definitions that almost never change, followed by a product catalog that is refreshed more often. Layers updating at different rates are one sign that automatic prompt caching should be followed by a further step. A prefix reused across many unrelated conversations is the other sign. In either case the step is an explicit breakpoint on the static prefix. Per-request values must stay out of the region above it and go in the user turn.